**Short chats read fine, long agent sessions don't. Why the difference?**

*I assumed Claude Fable 5 writes the same way regardless of session length.*

Extended or agentic conversations, those with many tool calls or a large working context, can change how it writes. Claude Fable 5 may slip into arrow-chain shorthand, go deep into implementation detail, phrase things too technically, or refer to thinking the user never saw. A communication-style addendum, a passage in your prompt about how to write for the user, mitigates this. It separates working text from the final report:

```text
Terse shorthand is fine between tool calls. Your final summary is different: it's for a reader who didn't see any of that.
```

Brief notes stay allowed while the work is under way, and the closing summary has to make sense to someone arriving cold.